# Worked example: turning off Claude Desktop extensions on a shared computer

An IT administrator manages a computer where several people sign in to Claude Desktop. She wants desktop extensions, which are local MCP servers installed in the app, to be off for all of them. She uses a device key, a setting that her device management tool installs on the computer and that applies to any account.

**Setting the key.** She sets `isDesktopExtensionEnabled` to `false`. Installed extensions then stop loading on that computer, and new ones can't be installed.

**Checking the result.** On the managed computer she quits Claude Desktop and opens it again. In a browser on the same machine she opens the **Extensions** page in **Settings** at https://claude.ai/desktop/settings/desktop/extensions. Claude Desktop shows "Extensions are disabled on this device".

**When that message proves nothing.** Suppose her organization also uses **Block all desktop extensions**, the beta Enterprise control that needs Claude Desktop 4.29.0 or later and turns extensions off for organization accounts. The same message then appears whether or not the key is present, so she would generate a diagnostic report instead.

**A second computer with the opposite value.** Another machine already has `isDesktopExtensionEnabled` set to `true`. With Block all in effect, the key still decides whether extensions work on that machine, and a value of `true` is no exception. The directory is handled separately: it remains hidden there unless `isDesktopExtensionDirectoryEnabled` is also set to `true`.